An `axt-verify` upgrade for a new leaf version of the Access Transparency transparency log (beta) uses the same install line as the original setup:

```bash
go install github.com/anthropics/axt-verify/cmd/axt-verify@latest
```

Afterward, run the verifier with the same `--org`, the same `--state` file and the same schedule. Because the newer release also rebuilds earlier leaf versions (the fixed field sets used for log entries), it verifies your log as before until the log begins writing the new version.